Developers who have a Skill folder ready, for example `financial_skill/`, can get it into their Claude workspace in two forms: as separate file objects, or as one archive built with `zip -r financial_skill.zip financial_skill/`. What identifies a file is the name sent with it. In cURL that name is set by the `;filename=` suffix, while SDK calls take it through their file name arguments. Sending the files this way is how a custom Agent Skill is created.